A corporate development manager is studying a family-owned manufacturer with no listed shares and doubts that a standard company profile is possible. The S&P Global tear-sheet skill in anthropics/financial-services works for such companies. S&P Capital IQ (CIQ) includes private company data, so the skill tells Claude to query in the same way as for a public company, while expecting sparser results.

The content shifts to match what exists. For a private company, the tear sheet skips stock price, 52-week range, beta, stock performance, consensus estimates and trading comps. It leans into the business overview, relationships, ownership structure and whatever financials are available. The skill also requires that "Private Company" be noted prominently in the header, so the manager's document would state the company's status at the top.